**Q: I mapped a network drive, then opened a brand-new session in Claude Desktop on 3P for Windows. A new session means a fresh sandbox, so shell commands should see the drive now, right?**

Not necessarily. In Claude Desktop on third-party (3P) on Windows, the sandbox, meaning the VM where the agent runs code, can stay running between sessions. If it was already up when you mapped the drive, the drive counts as mapped late: file tools can work with it, but shell commands can't reach it until the sandbox next restarts.

Until then, copy the relevant files to a local folder before running a script or build on them. A restart won't help if the attached folder is below a DFS link, since shell commands never reach such a folder.